Board slides that opened with the answer were what the manager requested after the document stage of Anthropic's demo about a hypothetical retail company. The doc they were to be built from combined text, charts, and interactive elements, and a teammate had reviewed it at the same time. Among its features was a slider linking sales to the distance between a new store and an existing store. The model that produced the document from its own analysis was Claude Opus 5.5.